**Per-surface load testing for plugins**

Loading the plugin on each surface is one of two behavior tests that a developer should complete before submitting a plugin to the Claude plugin directory. The step is to load the plugin on every surface its users will use and see how it loads there. The other test compares output with and without the plugin. Both are the developer's job, because the directory's validation and scan check how the plugin is built and not whether it helps the people who install it.